A `thinking` object that switches off Claude's up-front reasoning holds exactly one field and nothing else. Which value goes in that field depends on the model, since no model accepts both options and some accept none. In Messages API calls from the Anthropic Python SDK, the field is `thinking.type`, and its two off values look like this:

```python
thinking={"type": "between_tools"}  # Claude Sonnet 5.5
thinking={"type": "disabled"}       # models that accept it, such as Claude Haiku 5.5
```